Deciding when to stop tracking a failed dynamic workflow run in a Claude Managed Agents (beta) session depends on event order. The error is reported twice: once on `workflow_run.error`, and then again inside the result of the closing status event, where `result.type` is `"error"`. Dropping the run at the first report would miss the second. The signal to stop tracking is that closing event, `workflow_run.status_ended`.